**Invoiced billing and the domain requirements**

Invoiced billing, in which Anthropic invoices an organization for API usage and the organization buys no prepaid credits, lifts the domain-related requirements for publishing a Linked billing app in the Claude Platform OAuth beta:

- No domain has to be proven.
- The app can be published without a homepage.
- Its redirect URIs aren't held to the redirect URI rule.

One condition stays in force: client authentication must already be set up when the app is published.